`aws iam get-outbound-web-identity-federation-info` verifies outbound web identity federation, the STS capability that Claude Platform on AWS requires, and returns the AWS account's issuer URL. Its companion, `aws iam enable-outbound-web-identity-federation`, turns the capability on and is needed once per account. If the enable command answers `[ERROR] (FeatureEnabled) ... already enabled`, the setting was on already and you can move on.

```bash
aws iam enable-outbound-web-identity-federation
aws iam get-outbound-web-identity-federation-info
```